**Is 128K a hard ceiling on what Claude Opus 5 can write in one response?**

It is the ceiling for one API, not for the model everywhere. The 128K-token max output applies to the synchronous Messages API. Through the Message Batches API, Claude Opus 5 can produce up to 300K output tokens, provided that you send the beta header `output-300k-2026-03-24`. You need both pieces: the request goes through Message Batches, and it carries the header. Say a generated translation of a long manual would run to 200K tokens. That exceeds the synchronous limit but fits within the batch limit. The higher limit is a beta feature.